Blaxel is a plugin listed in the Claude plugin marketplace on claude.com. It supplies Blaxel agent skills for building and deploying AI workloads, and it includes two of them. The first, blaxel-sdk, is the Blaxel SDK skill, used for creating cloud sandboxes and deploying agents. The second, blaxel-cli, is the Blaxel CLI skill, used for managing Blaxel resources from the command line.